**Restart or continue: two shapes of a fallback credit retry compared**

After a refusal on the Claude Messages API, a retry that redeems fallback credit (beta, with `fallback-credit-2026-07-01` on both requests) takes one of two shapes. The refusal's `stop_details.fallback_has_prefill_claim` tells you whether the second shape is open.

| | Restart | Continue |
|---|---|---|
| Used when | The claim is not `true` | The claim is `true` |
| Messages sent | The original ones | The originals plus one final assistant message holding the refused `content` |
| Fallback model's work | Starts the answer over | Picks up after the partial answer |
| Token sent | Yes | Yes |

Continuing has one more benefit: server tools that already ran are not run again.

In Python, a single conditional selects the shape. Here `send` is a helper around `client.beta.messages.create`, and `response` is a refusal from `claude-opus-5-5`.

```python
details = response.stop_details
if details.fallback_has_prefill_claim:
    messages = [*messages, continuation(response.content)]
response = send("claude-opus-4-8", messages, details.fallback_credit_token)
```

The `send` call sits outside the `if`, so both shapes reach `claude-opus-4-8` with the token.

Refused content needs two cleanup steps before it is reused. Drop tool calls that have no result, and only then strip trailing whitespace from the last block if it is text.

```python
def continuation(content):
    blocks = [block for block in content if block.type != "tool_use"]
    if blocks and blocks[-1].type == "text":
        blocks[-1] = blocks[-1].model_copy(update={"text": blocks[-1].text.rstrip()})
    return {"role": "assistant", "content": blocks}
```

Continuing does not widen what the token reprices. It moves the part of the prompt that the first model read from its cache to the cache read price. The refused call and the retry's other tokens are billed as usual.